To keep its Salesforce work within a fixed boundary, Anthropic's small-business plugin gives its `crm-autopilot` skill a written list of the objects and fields it may read and write; anything in the org that is not on the list stays untouched. The names on it are drawn from two places: the API names of standard objects, and Salesforce's published tool contract for Headless 360, the server the skill connects through. The list defers to the live system, since an operation name returned by `discover` counts as the truth over it. The list is the file `salesforce-fields.md` in the anthropics/knowledge-work-plugins repository.